**I deleted a chat through the Compliance API an hour ago. Where is the activity for its cloud session?**

It may not have arrived yet. A `ccr_session_deleted` activity in the Compliance API Activity Feed records the deletion of a session in the cloud, and it can land hours or days after the Compliance API or your retention policy deletes the session's chat. Its `created_at` holds the time of the deletion, so a late entry falls inside a window you may already have read. Query older time windows again and deduplicate on `id`. One case produces no entry at all: sessions deleted because a user deleted a scheduled task get no `ccr_session_deleted` activity.